The operations manager of a small consultancy has no developers on staff. He wants to ask about invoices and contracts in ordinary sentences, but he assumes someone would first have to write software linking the company's billing system to an AI tool.

According to the Tabs listing in the Claude marketplace, no such work is needed. Users connect their AI tools to Tabs through the Tabs MCP connector, which works over the Model Context Protocol, and then ask questions in natural language. Tabs states that there is "no custom integration code required." For this manager, the steps are to connect Claude to Tabs, starting from the listing's "Add to Claude" button, and then to type questions about billing, revenue and contract data in plain words.